**What `sub` depends on**

In signing in with Claude, a beta feature, `sub` identifies a person relative to one particular OAuth app in the Claude Console. Two apps give the same person two different `sub` values. This is why a developer who lets people sign up while adding a connector in Claude should cover both the product and the connector with one OAuth app: separate apps can leave a single person with two accounts.